A game designer keeps a folder called `/work/[WIP] project` and wants to hide the `.env` files inside it from a sandboxed tool. She worries that the square brackets will be taken as wildcard syntax and her rule will miss her folder.

Anthropic Sandbox Runtime (srt) reads a filesystem entry containing `*`, `?`, `[` or `]` as a pattern, and also as the path it spells when the part holding those characters exists on disk. A deny covers every reading, and an allow allows every reading.

Since her folder exists, this entry is both the full pattern and the pattern `**/.env` beneath that folder:

```json
{
  "filesystem": {
    "denyRead": ["/work/[WIP] project/**/.env"]
  }
}
```

Likewise, `/work/[WIP] project/keep` is both the pattern and the path.